Marta runs infrastructure for a logistics company, and her log viewer is crowded with routine startup and status lines from the gateway that her developers sign in to for Claude Code. She has been filtering them out by hand with a script.

Claude apps gateway has a built-in control for this. Its operational log, the human-readable `[gateway]`-prefixed lines for boot, warnings, and upstream errors, follows the `CLAUDE_GATEWAY_LOG_LEVEL` environment variable. The accepted values are `debug`, `info`, `warn`, and `error`, and the default is `info`. To quiet the log, Marta can set:

```bash
CLAUDE_GATEWAY_LOG_LEVEL=warn
```

The level applies only to the operational log. Audit events, the single-line JSON records of security-relevant events such as `session.mint` and `inference`, are emitted at every level, so Marta keeps all of them after the change.